**Briefing: Research Inputs for the fsi-strip-profile Skill**

This briefing covers where the fsi-strip-profile skill gets its data and which figures it must collect. The skill belongs to the investment-banking plugin in the anthropics/financial-services repository and creates company profiles on slides.

**Primary material.** Company filings come first, through BamSEC and SEC EDGAR, with attention to "Item 1. Business" and MD&A (management's discussion and analysis). Investor presentations and the corporate website are also listed as primary.

**Market data.** Price, shares, market cap, net debt, EV (enterprise value) and ownership are drawn from Bloomberg, FactSet or CapIQ.

**Estimates.** Forward figures use FactSet/CapIQ consensus for NTM (next twelve months) revenue, EBITDA and EPS.

**News.** The skill looks at press releases from the last 90 days, M&A activity and guidance changes.

**Required metrics.** Five groups must be gathered:

- Financials for ±3 years: revenue, EBITDA, margins (%), EPS and FCF (free cash flow).
- Valuation: market cap, EV, and the EV/Revenue, EV/EBITDA and P/E multiples.
- Growth: year-over-year growth rates (%).
- Ownership: the top 5 shareholders with their % ownership.
- Segments: product mix and/or geographic mix as a % breakdown.

**Normalization.** Two rules apply to the collected numbers. All amounts are converted to one consistent currency, and a single scale is used throughout the profile. That scale is either $mm or $bn, and the two are never mixed.